# Troubleshooting: data missing from your Inference hooks server's logs

These entries cover an AI security server, the HTTPS service that returns allow or deny verdicts for Inference hooks (Claude Enterprise only). Each signed request it receives is a frame.

**A `"tool_call"` frame has no user messages.** This is expected. Its `messages` array holds just Claude's newest `assistant` message, since the prompt frame before that model call carried the history. Parse the final entry instead of the first, because earlier messages may be added in front later.

**Tool output isn't in the tool call frame.** That frame carries arguments only. Output reaches you only when it goes back to Claude in a later prompt frame, normally as a `tool_result` block. In Claude Code and Cowork, a result arriving while Claude works on something else can show up in a `text` block of a `user` message. Some results are swapped for a placeholder or omitted.

**Claude called a tool and no frame arrived.** Some tool calls might be left out, and a response made up only of those produces no tool call frame.

**Extra tool call frames appeared.** Code running in the code execution tool can call tools, and Anthropic sends those calls in frames of their own before they run.

**No file frame ever arrives.** File frames (`type` of `"file"`) belong to file checks, a beta feature. Your organization needs **Check files** on, and a member must upload a file that a check covers. **Test connection** never sends one.

**The file frame lacks the file.** The `file.content` field is always present, but it holds either the file or the reason it wasn't sent. With **Send file content** off, you get:

```json
{"type": "not_sent", "reason": "not_enabled"}
```

The frame's `file.sensitivity_labels` object, which reports what Anthropic found when looking for labels, is always there too.